`inline-tools-2026-09-15`, a Claude API beta, turns a mid-conversation tool change into an append instead of an edit. Every request repeats the `tools` array exactly as the first request had it. A later change, such as a new tool or a revised schema, travels in one `role: "system"` message added to the history. This matters for preserved thinking, under which the API checks that the conversation before a replayed `thinking` block is unchanged. Since no earlier content shifts, the thinking blocks produced before the change continue to verify.